**Just started with prompt caching. What does Claude Sonnet 5.5 charge when a request hits the cache, and can I use that number for other Claude models?**

A cache read, meaning repeated prompt content served from the cache, currently costs $0.10 USD per million tokens on Claude Sonnet 5.5. At launch the price was $0.20 USD, so it is now half that. Ten million cache-read tokens on Claude Sonnet 5.5 come to $1 USD today, against $2 USD at the launch rate.

Keep that number for Claude Sonnet 5.5 only. Cache-read prices differ by model, so no single figure holds across the lineup, and each model in your estimate needs its own rate.